"Can we give the pipeline admin power over the winter-season workspace only?" asks the lead on a ski-resort app. She also assumes the pipeline will be able to do whatever she can do herself.

Neither holds for the Workload Identity Federation (WIF) endpoints of Claude Platform's Admin API. Every request needs an OAuth bearer token carrying `org:admin`. That scope covers the whole organization, and these endpoints ignore any workspace binding. Anthropic grants it only to users and service accounts with the admin role.

The way the token is obtained also changes its permissions. A token from her own login acts as a user. A federated token, which the pipeline gets by exchanging its identity token, acts as a service account and cannot perform every WIF management operation.